**Pre-flight checklist for a schema that Python code builds at runtime**

A form builder lets customers define their own fields, so no fixed class describes the data that Claude should extract. Structured outputs, which make Claude's response follow a JSON schema sent with the request, handle this case with a raw schema: plain JSON, the form meant for schemas generated at runtime, loaded from files or drawn from OpenAPI specs.

Check four things before sending.

1. Every object has `additionalProperties` set to `false`, nested objects included.
2. Unsupported JSON Schema features are gone. The API returns a 400 error for them.
3. Keywords from outside JSON Schema are gone too. OpenAPI's `nullable` is one such keyword.
4. The schema sits under `output_config.format`, next to `"type": "json_schema"`.

```python
import json
import anthropic

def text_fields(names):
    return {
        "type": "object",
        "properties": {n: {"type": "string"} for n in names},
        "required": list(names),
        "additionalProperties": False,
    }

client = anthropic.Anthropic()
response = client.messages.create(
    model="claude-opus-5-6",
    max_tokens=1024,
    messages=[{"role": "user", "content": "Extract the venue and city: The meetup is at Harbor Hall in Lisbon."}],
    output_config={
        "format": {"type": "json_schema", "schema": text_fields(["venue", "city"])}
    },
)
text = next(block.text for block in response.content if block.type == "text")
event = json.loads(text)
```

The helper `text_fields` is application code that satisfies the first check for each object it builds. The last two lines deal with the reply: the JSON arrives as a string in the response's text content block, so the code picks the block whose `type` is `"text"` and turns it into a dictionary with `json.loads(text)`.